# Design note: judging RAG answers on substance

A retrieval augmented generation (RAG) system has Claude answer from retrieved documents, and a right answer can be phrased in many ways. The July 2024 Claude Cookbook RAG guide follows an empirical approach to prompt performance, and its end-to-end evaluation uses a model as the grader. Claude 3.5 Sonnet filled that role in the recorded run, grading answers from Claude 3 Haiku.

**Inputs and output.** The judge sees a Generated Answer and a Correct Answer. It replies with its reasoning first and a verdict second, both wrapped in `<content>`:

```xml
<content>
<explanation>The Generated Answer is exactly identical to the Correct Answer, stating that Anthropic's IPv6 address range is 2607:6bc0::/48. There are no differences in wording or substance, and all critical information is present.</explanation>
<is_correct>true</is_correct>
</content>
```

A failing answer carries `<is_correct>false</is_correct>` in the same place.

**Grading rule.** Identical wording is not required. A more concise answer passes when it holds the same essential information as the reference, does not contradict it and omits nothing critical.

**Comparison.** Results for the three pipelines are drawn together by `plot_performance`, a helper from the guide's Python notebook:

```python
plot_performance(
    "evaluation/json_results",
    ["Basic RAG", "Summary Indexing", "Summary Indexing + Re-Ranking"],
    colors=["skyblue", "lightgreen", "salmon"],
)
```

**Limits of the setup.** A Jupyter Notebook serves well at the start of prompt engineering. Once datasets grow and the number of prompts rises, tooling that scales becomes important, and the guide turns to the open source toolkit Promptfoo at that stage.